Once Claude ends its turn with a background call still running, Anthropic's Python async tool loop tutorial for the Messages API waits up to 1800 seconds (30 minutes) and ends if nothing finishes. A tool that needs 40 minutes could therefore be stopped before it completes, so this limit should exceed the run time of the slowest tool. A separate 600-second limit caps one call to the `wait` tool. The tutorial program picked both values, and an application can choose its own. The 1800-second constant is `MAX_IDLE_SECONDS`, and the 600-second one is `MAX_WAIT_SECONDS`.